Policy limit fetching in Claude Code, which retrieves limits such as remote control restrictions, was extended in version 2.1.69 (March 5, 2026) to Team plan OAuth users, having covered only Enterprise before. The VS Code permission mode picker changed in that release too. It began to respect `permissions.disableBypassPermissionsMode` from the effective Claude Code settings, including managed/policy settings, and it hid bypass permissions mode when the value was `disable`.